Richpanel says its customers use the helpdesk for more than order and subscription requests. Three further uses appear on its Claude marketplace listing: multi-brand and multi-store support from one inbox, management of social media comments and DMs (direct messages), and QA (quality assurance) on 100% of conversations. These are uses reported by Richpanel itself.